**We keep our plugins in a marketplace synced from Git. Can our CI job upload tagged builds into it through the API?**

Not into that one, because a marketplace synchronized from Git accepts no uploads. To publish builds from a release pipeline with the Plugins API (available to Claude Enterprise organizations), the plugin has to meet two conditions: it is organization-owned, and it lives in a `manual` marketplace.

The pipeline authenticates with an Enterprise Admin API key, and that key needs two scopes: `read:plugins` and `write:plugins`. The read scope is accepted by the `GET` calls, such as checking a version's content scan. The write scope is accepted by the `POST` calls, such as uploading a version and choosing which version members are served.